Searching the agent definition for a place to put secrets, a developer on a concert-hall seat-map widget finds none in the GitHub setup. He has one token for the repository and expects it to cover opening pull requests too.

In a Claude Managed Agents GitHub setup, both credentials arrive when the session is created, and they serve different purposes:

```python
import os

session = client.beta.sessions.create(
    agent=agent.id,
    environment_id=env_id,
    vault_ids=[vault_id],  # GitHub MCP OAuth credential
    resources=[{
        "type": "github_repository",
        "url": "https://github.com/owner/repo",
        "authorization_token": os.environ["GITHUB_TOKEN"],  # clone token
    }],
)
```

In this Python call, the vault listed in `vault_ids` holds the OAuth credential for GitHub's MCP server, whose `create_pull_request` tool opens pull requests. The resource's `authorization_token` is the repo clone token, also used for `git pull` and `git push`. That token does not authenticate the MCP server, so his single secret is not enough.